`ending_date` is exclusive on Get Chat Project Usage and Get Project Usage, the Claude Enterprise Analytics API endpoints that supply names for claude.ai project IDs. The day it names is not part of the period, which begins at `starting_date`. A lookup for all of November 2026 therefore ends on the first day of December:

```
starting_date=2026-11-01
ending_date=2026-12-01
```

Sending `ending_date=2026-11-30` would leave November 30 out of the range.